Claude Enterprise billing varies along two lines. One is the plan type, which is either self-serve or sales-assisted. The other is the seat model, which is either the current single Enterprise seat or a legacy seat type. Someone who doesn't know which plan type their organization has can check with the person who set up the Enterprise account or contact their Anthropic account manager.